The inclusive language checklist is one of the writing principles in the Job Post Structure Guide, part of the job-post-builder skill in Anthropic's Small Business plugin. It has four items:

- Avoid "rockstar", "ninja", "guru" and "hustle culture" signals.
- Avoid unnecessary degree requirements if experience is a valid substitute.
- Avoid gendered language.
- Aim for a grade level of 10–12 on the Flesch-Kincaid readability measure.